A score of 61.7 is what Claude Opus 5.5 at `low` effort reached when it had Claude Fable 5.1 on call, and running without that help scored 7 points higher. Spend was roughly equal either way. Out of 300 tasks, Opus 5.5 asked for guidance on exactly one. The gap was larger than run-to-run noise, and it comes from Anthropic's measurement of the advisor strategy on the Chartography benchmark.